**Q: How can our alerting system kick off Claude Code when something fires?**

Use an API trigger on a Claude Code cloud scheduled task (research preview, so the API surface may change). The trigger gives the task a dedicated HTTP endpoint. A POST with the task's token in the `Authorization: Bearer` header starts a new session and returns a session URL. It also suits deploy pipelines, internal tools, or anything that can make an authenticated HTTP request.

```bash
curl -X POST https://api.anthropic.com/v1/claude_code/routines/trig_01ABCDEFGHJKLMNOPQRSTUVW/fire \
  -H "Authorization: Bearer sk-ant-oat01-xxxxx" \
  -H "anthropic-beta: experimental-cc-routine-2026-04-01" \
  -H "anthropic-version: 2023-06-01" \
  -H "Content-Type: application/json" \
  -d '{"text": "Sentry alert SEN-4521 fired in prod. Stack trace attached."}'
```

Replace the placeholder task ID and token with your own. The optional `text` arrives labeled as untrusted data, so the saved prompt must opt in to acting on it.